# Three mistaken beliefs about lead agents and subagents in Claude Fable 5.1

In some coding agents, Claude Fable 5.1 acts as a lead agent: it hands pieces of a job to subagents, which carry them out and report back. Developers who notice the lead sitting idle during that work tend to hold one of the beliefs below.

**"An idle lead is just the price of delegation."** Often the idleness is imposed by the harness, the code around the model, when it makes the lead stop until each subagent finishes. The remedy is to remove that forced stop. On coding tasks, a Claude Fable 5.1 lead that is allowed to continue finishes in less time on average.

**"Going faster must cost more or produce worse code."** The gain is in average time to completion. Quality, token usage, and cost stay similar on coding tasks. Do not expect the change to reduce the bill or raise the quality of the code either, since those measures land at about the same level as before.

**"Once the lead is free to continue, it should never pause."** Claude Fable 5.1 still waits often, even with the freedom to move on. The average improves because of the runs in which it picks up other work, so a single run that shows no speedup does not mean the setup is broken.

Waiting is part of the intended design. The harness offers two distinct tools: one starts a subagent and returns immediately, and another is there for the lead to call when it wants to wait for a result. Splitting them turns the pause into something the lead chooses, where a single blocking tool would impose it on every delegation.